The Skyline codebase at the University of Washington's MacCoss Lab holds 700,000+ lines of C#. Skyline is open source protein analysis software, and a small team has maintained its code for 17 years while running 200,000+ automated nightly tests. The codebase absorbed the contributions of developers who joined and left, and by 2024 certain areas had grown untouchable as a result of that turnover.